The MCP Infrastructure Working Group provides shared workflows for the Model Context Protocol project and judges itself partly on whether they are used. One of its success criteria is that maintainers use shared workflows for common tasks. To assess this, the group tracks two things: adoption of the workflows and failures. Requiring migrations without agreement from a service's owners is outside the group's scope.